**Someone set Claude up to do recurring work in our Slack channel months ago. How do I see what's scheduled and whether it ran?**

Claude Tag calls those jobs routines, and the channel's Configure page on claude.ai lists them. Send `@Claude !configure` in the channel or click **Configure** in the footer of one of Claude's replies there, then open the **Scheduled tasks** tab. For every routine in the channel, the tab shows three details: its schedule, its status, and its last run.

To alter a routine, talk to Claude in the channel, since that is how routines are changed.